Priya maintains the internal tools at a logistics startup. She has inherited a nightly script that pulls the organization's Claude token counts, but the base address was lost in a config cleanup, and all she has left is a comment saying "usage by day."

The script was calling Get Messages Usage Report, which returns an organization's Messages API usage aggregated into time buckets. On the Claude API it is a GET request to `https://api.anthropic.com/v1/organizations/usage_report/messages`. Restoring that URL gets the script pointed at the right place again.

Priya should also know that this endpoint belongs to the legacy Usage and Cost API. If she were building the report from scratch, the right choice would be `GET /v1/organizations/analytics/usage` in the Usage and Cost Analytics API. For an existing integration like hers, Anthropic offers a guide called Migrate from the Usage and Cost API.